**How to do a Claude Console cleanup: Workbench data, prompt tools and key lifetimes**

Two July 2026 announcements affect anyone who maintains a Claude Console organization: a retirement dated August 17, 2026, and a new expiration option for keys.

1. **Account for legacy Workbench data.** The legacy Workbench at platform.claude.com/workbench was announced for sunset, with access ending on August 17, 2026. The updated tool at platform.claude.com/playground does not support its saved prompts, variables or evals. The export options for data worth keeping were the banner and your **Organizational Settings**.

2. **Search your code for the experimental prompt tools APIs.** Three endpoints share the Workbench's retirement date of August 17, 2026, and requests to them return an error after removal:

```
/v1/experimental/generate_prompt
/v1/experimental/improve_prompt
/v1/experimental/templatize_prompt
```

   They generated, improved and templatized prompts, respectively. Remove any call to them.

3. **Choose a lifetime for each new key.** API keys are created on the Console's API keys page and Admin API keys on the Admin keys page. Since July 8, 2026, creating either kind of key lets you pick a preset, a custom duration, or **Never** as the expiration. Keys that already existed on that date are unaffected.

4. **Plan for the expiry notice.** Anthropic emails the key's creator ahead of expiration when the key's lifetime is at least 7 days. That condition covers a 30-day key, and a 3-day key falls below it.

5. **Check expirations from a script.** The Admin API's List API Keys call reports each key's expiration in the `expires_at` field, which lets you see which keys end soon without waiting for an email.